A Claude Code plugin can store a counter as an `iteration:` field in its settings file and raise it by one from bash. `grep '^iteration:'` and `sed 's/iteration: *//'` pull the present number into `CURRENT`, and `NEXT=$((CURRENT + 1))` computes the new one. The substitution `sed "s/^iteration: .*/iteration: $NEXT/"` sends the updated content to a temp file, which `mv "$TEMP_FILE" "$FILE"` then puts in place of the original. Anthropic's plugin-dev toolkit gives this as the "Update Single Field" example in its plugin-settings reference on parsing `.claude/plugin-name.local.md` files.